Release manager Oleg works at an accounting software firm, where several references to a skill simply point at whatever is newest. Before each release he wants to record exactly which revision that is, and he asks whether the value could ever come back empty.

The Anthropic Terraform provider (`anthropics/anthropic`, a public beta) includes the `anthropic_skill` data source, which reads a skill. Its read-only String attribute `latest_version_id` holds the ID of the newest Skill Version, and this is the version that `latest` references resolve to. The attribute is always set, because a Skill holds at least one version. Oleg therefore needs no special handling for a missing value. He adds an output and copies the result into his release notes:

```hcl
data "anthropic_skill" "invoices" {
  skill_id = var.skill_id
}

output "newest_version" {
  value = data.anthropic_skill.invoices.latest_version_id
}
```

Here `var.skill_id` holds the skill's unique identifier.